To spare customers future stack updates, the Enterprise Frontier Safeguards (EFS) S3 template provisions more than may be needed at first. All seven IAM roles are created regardless of what the bucket is chosen to keep, although none has the power to write, alter or remove a customer's responses to review cases. A policy reviewer will also find six statements that were idle at the time the file was written, held ready for later use: `ListUnfinishedMultipartUploads`, `ReadInventoryManifests`, `ListInventoryReports`, `ReadBucketTags`, `ReadIntelligentTieringConfiguration` and `DescribeBucketKey`.